A model can appear in a platform's availability table for the advisor (beta) and still be missing from a given executor's accepted advisors. Here the executor is the model doing the work, and the advisor is the model it asks for a plan. Claude Haiku 4.5 as executor takes 17 advisors, and one Mythos model is absent from them. That same model is also absent from Claude Platform on AWS, although the Claude API lists it for the Messages API and for Managed Agents. The model is Claude Mythos Preview.